Grant applications for a wildlife charity are assembled by a Go program in which Claude pulls figures from report after report. The conversation keeps growing, and the developer has started deleting old messages by hand to shorten it. The Anthropic Go SDK's beta tool runner, its automatic loop for tool use, has a method for this job: `CompactBeforeNextTurn` replaces the history with a summary.

Its argument is an `anthropic.BetaCompactionConfigUnionParam{}`:

```go
runner.CompactBeforeNextTurn(anthropic.BetaCompactionConfigUnionParam{})
```

The call depends on a beta value, so `Betas` has to contain `anthropic.AnthropicBetaCompact2026_09_04`. Here `runner` is the value returned by `client.Beta.Messages.NewToolRunner`. The charity's program can step through the run with `NextMessage()` and request compaction at a point it chooses, such as after finishing a batch of reports.